The Infrastructure Working Group of the Model Context Protocol (MCP) project carries out governance decisions and does not make them. MCP governance defines who can do what, and the Infrastructure WG implements those decisions through standard tools and workflows. The group's scope excludes setting governance policy, deciding who holds a role and changing approval requirements. It also excludes setting voting rules, moderation policy or communications policy.